Working in a state that wrote its own English standards, a district curriculum coordinator wants the summary at the top of an adapted lesson to be brief and to cite codes honestly. The `k12-lesson-differentiation` skill in anthropics/k12-teacher-skills limits the ELA plan's Differentiation Overview to one short paragraph of at most 3 sentences. It covers the approach, confirms that the text is shared across all tiers, and names the prerequisite standard and the forward standard by code plus a short gist. Full standard text is never pasted there, because the target standard already appears verbatim in the header. For codes, the skill uses CCSS (Common Core State Standards) if the state uses CCSS or CCSS-aligned standards. It draws on the state's vertical alignment when the state is known, and it footnotes the CCSS code when that code serves as a proxy for a non-CCSS state.